`Traces.MaxContentBytes` is how the C# and Go SDKs spell the content size field of a Claude telemetry destination; Java and PHP write `traces.maxContentBytes`, and the base form is `traces.max_content_bytes`. Its value is a number of bytes that your observability platform accepts. The Admin API create request sends it together with the platform's endpoint URL and headers. Further methods of the telemetry destinations API list, test, change, or delete destinations, and add or remove a single workspace.